An online retailer's product-description generator uses Claude, and its new encryption key shares an Azure vault with other keys. The administrator needs to let Anthropic use that one key and is about to grant access on the whole vault.

With customer-managed encryption keys (CMEK) on Azure Key Vault, the role goes on the key itself. In the Azure portal:

1. Open the vault, select **Keys**, and open the key, not the vault.
2. On its **Access control (IAM)** tab, click **Add > Add role assignment**.
3. On **Role**, select **Key Vault Crypto Service Encryption User**.
4. On **Members**, click **Select members** and choose `anthropic-cmek-client-us`, Anthropic's service principal, which must already exist in the tenant.
5. Finish with **Review + assign**.

The role lets Anthropic's application read the key's metadata and use the key to wrap and unwrap other keys.